Dmitri's new cost dashboard claimed that one summarizing skill had run up $1,250 in a day, and his manager was alarmed. The dashboard had put a dollar sign in front of a raw value from the Claude API's Get Skill Usage endpoint (`GET /v1/organizations/analytics/skills`, Claude Enterprise plan, `read:analytics` API key):

```json
{ "estimated_overage_spend": "1250", "currency": "USD" }
```

Both monetary fields, `estimated_overage_spend` and `attributed_list_price`, are decimal strings in the minor unit of `currency`. For USD that unit is cents, so "1250" is $12.50. Dmitri should parse the string as a decimal and divide by 100, not parse it as an integer, because `estimated_overage_spend` can contain fractional cents. The `currency` field is an uppercase ISO-4217 code. It is always "USD" when either amount is populated and null when both amounts are null.